**Order of checks when handling a Claude Sonnet 5.6 response**

Success on your previous model is no guarantee that Claude Sonnet 5.6 will answer the same Messages API request, because its safety classifiers can refuse it. Response handling therefore needs a first step before the content is used: find out whether the response has `stop_reason: "refusal"`. If it does, the next question is the kind of refusal. The category can be found in `stop_details`, which Java and PHP call `stopDetails` and C# and Go call `StopDetails`.